**`"citations": {"enabled": true}` on an uploaded document**

`"citations": {"enabled": true}` turns on citations for a PDF or plain-text file that was uploaded through the Claude Files API. It is an optional field of the `document` content block in a Messages API request. Two other optional fields share its level: `title`, a string, and `context`, a string describing the document. All three are siblings of `source`, not members of it.

```json
{
  "type": "document",
  "source": {"type": "file", "file_id": "file_011CNha8iCJcU1wXNR6q4V8w"},
  "title": "Document Title",
  "context": "Context about the document",
  "citations": {"enabled": true}
}
```